**One collector address for everything Claude Code reports**

A site reliability engineer named Tomasz runs a single telemetry collector on his workstation. He wants Claude Code's usage numbers and its events to arrive at that one address, without repeating the address for each kind of data.

Claude Code's OpenTelemetry export has two general variables for its OTLP exporter. `OTEL_EXPORTER_OTLP_ENDPOINT` names the collector for all signals, and `OTEL_EXPORTER_OTLP_PROTOCOL` picks the protocol for all signals: `grpc`, `http/json` or `http/protobuf`.

```bash
export CLAUDE_CODE_ENABLE_TELEMETRY=1
export OTEL_METRICS_EXPORTER=otlp
export OTEL_LOGS_EXPORTER=otlp
export OTEL_EXPORTER_OTLP_PROTOCOL=grpc
export OTEL_EXPORTER_OTLP_ENDPOINT=http://localhost:4317
claude
```

One exception applies. If an administrator has set **OTLP endpoint** under **Telemetry & updates** in the Enterprise Admin Console, terminal sessions that export there ignore the endpoint and protocol variables, and the destination has to be changed in the console.